**Q: I'm planning to move an archive of engineering PDFs into Claude's file storage. One of them is 620 MB and the whole set is roughly 300 GB. Will that fit?**

The set fits in total, but that one file does not. The Claude Files API, which stores uploads so Messages API requests can reference them by `file_id`, has two size limits. A single file can be at most 500 MB, so the 620 MB PDF is over the maximum. Total storage is capped at 1 TB per organization, and 300 GB is within that. Because the 1 TB limit applies to the organization, files that other teams in your organization have uploaded count toward the same total.